**MCP Bundles (MCPB) and the Connectors Directory**

MCP Bundles, abbreviated MCPB, are a way of packaging local MCP servers, and Claude's Connectors Directory no longer accepts local servers packaged that way. Desktop extension listings in the directory are deprecated. An author who has a local MCP server and wants to distribute it through the directory includes the server in a plugin. The **MCP connector** option in the developer portal is for remote, internet-hosted servers.